**The `id` field of file metadata in the Claude API**

`id` is a string field of the FileMetadata object, the per-file record that the Claude API returns from List Files (`GET /v1/files`). It is the file's unique object identifier, and an example value is `file_011CNha8iCJcU1wXNR6q4V8w`. The format and length of these IDs may change over time, so the example shows one possible shape and not a fixed pattern. The same values are what the endpoint's `ids[]` query parameter matches against.